A contracts manager is writing an internal guide on finding and retrieving agreements through Claude. She wants the guide to list the exact names of the tools involved, so that colleagues can recognize them.

Her team uses Chamelio, a platform for in-house legal teams, and its connector for Claude. The connector's document and search tools include these seven:

- `search_documents`
- `global_search`
- `get_document`
- `get_signed_documents`
- `download_file`
- `list_document_types`
- `list_org_fields`

Beside the names, her guide can state what Chamelio's listing says Claude can do with documents. Claude can search contracts by name or structured fields, read their extracted fields, summaries and attributes, and get download links for signed documents from completed workflows. She can also note the listing's statement that the connector never approves, signs, edits or deletes contracts.